A piano-practice coach built on Claude Fable 5.1 rebuilds every request from its database, and small details sometimes differ from one turn to the next. The developer has seen no errors so far and assumes that the differences are harmless.

That assumption is unsafe. Assistant turns include thinking blocks, and when these are sent back, the Claude API runs a prefix check on them. A thinking block passes only while everything before it is unchanged: the system prompt, the tool list and every earlier message.

A failed check might or might not result in a 400 error, so the absence of errors does not prove that the blocks are passing. The coach's code should handle both cases, the rejected request and the failure that brings no 400. It should also keep the system prompt, tools and earlier messages identical between requests, adding only new turns at the end.